**Looking outside the message array**

Developers hunting for lost reasoning on Claude Fable 5.2 may compare messages between two requests and find them identical. The difference can sit elsewhere in the request: system instructions that the app regenerated with different content, or an extra tool added after a plugin came online. Either change makes the Claude API's comparison fail for `thinking` blocks produced earlier, since each block's `signature` captured the `system` prompt and the `tools` alongside the messages. This comparison is the preserved-thinking check.